**Q: I assumed a teacher guide built on misconception research would cite the curriculum or studies behind it. Does Anthropic's k12-check-for-understanding skill do that?**

No, its data-use guardrail rules that out. In the `k12-check-for-understanding` skill, curriculum guidance and misconception data may inform how items are designed and how next steps are worded, but internally only. The skill states: "No curriculum, publisher, or research-source attribution appears anywhere in either file or in any chat message." The two files are the student check and the teacher guide. The guardrail also covers copying: Claude is told to write original items and never to reproduce retrieved student-facing text, contexts, or teacher notes verbatim.